**The `user-profiles-billing-2026-10-01` beta header**

`user-profiles-billing-2026-10-01` is the beta header for Linked billing, the Claude Platform feature that bills Claude API requests to a customer's own Claude organization. The feature's availability on the Claude API is beta. The header has a narrow scope: it is required only on requests that send `billing_policy`, and a request without `billing_policy` doesn't need it.